"Fixable" describes Tier 2 of the preserved-thinking severity scale for Claude API harnesses. Preserved thinking, on models such as Claude Mythos 5.2, requires that content already sent stay unchanged before a replayed `thinking` block. Tier 2 lists four violations: the tool set changed mid-conversation, a same-name tool's description or schema rebuilt, a per-turn reminder injected and then stripped, and tail state re-rendered every turn. The remedy is the append-only recipe, which adds new content instead of rewriting old content. For a same-name tool change, an append-only form requires the `inline-tools-2026-09-15` beta.